**Q: I build agents myself. In Genspark's Super Agent, which decisions does Claude make inside the loop, and how are hard planning problems handled?**

Genspark gives Claude four kinds of decisions at each step of a task: which of the 150+ available tools to call next, when to gather more information, when to backtrack, and when to summarize and return a result. For the most demanding planning problems, Genspark fans out to multiple frontier models in parallel and then uses Claude to reconcile their plans into one. This fits the Super Agent's model-agnostic design, in which different frontier models do different jobs. Anthropic's Genspark customer story presents this loop as one of Claude's two central roles, the other being code generation.